Back from a client trip, a consultant has loose expenses to attach to a report, a note to leave on it, a goal to revise and a colleague to look up. His firm runs Darwinbox. Four listed tools of the Darwinbox MCP server for Claude match these jobs:

```
darwinbox_add_unlinked_expenses_to_report
darwinbox_add_expense_report_comment
darwinbox_add_edit_goals
darwinbox_active_employee_search
```

The first two are expense tools, `darwinbox_add_edit_goals` handles goals, and `darwinbox_active_employee_search` is for employee search. For write actions, Claude shows him the details and asks for confirmation before filing. The tools act as him under his existing Darwinbox role permissions, and their availability depends on the modules and tool visibility configuration his firm has enabled for him.